`invalid_storage_arn` is an HTTP 400 error that the beta Create Workspace endpoint (`POST /v1/organizations/workspaces`) returns on Claude Platform on AWS. It covers two mistakes in the request's External Storage ID: the value is neither a bucket ARN nor an `estrg_` ID, or it is the `estrg_` ID of AWS storage. AWS storage has to be named by its bucket ARN, which responses return as its `id`:

```
arn:<partition>:s3:::<bucket_name>
```